A journalist covering developer conferences noticed that Anthropic had listed a follow-up day after its main developer event in San Francisco. She wondered why the company had bothered with an extra day instead of stopping at one.

Anthropic gave a direct reason. Demand to attend Code with Claude in person had far exceeded its expectations. To give more people access to the event experience, it added a second day, called Code with Claude: Extended San Francisco and dated May 7, 2026. That added day had a narrower audience: Anthropic set it up just for independent developers and early-stage founders. The journalist could therefore report the extra day as Anthropic's response to in-person demand that outran what it had expected.